Changing a molecule by drawing is possible in Claude on a computer with Claude Science added, starting from a molecule file requested from Claude and opened in the chat. How the drawing gets saved depends on the chat. Normally, **Done** followed by **Save** has Claude store it. If the chat is shared, selecting **Done** places the drawing in the message, and a request to Claude saves it. Either way, the control that starts the drawing is **Edit**.